Five PHP cron jobs at a regional bus company call Claude, and each one pastes in the same lines to attach a random trace ID. A sixth job forgot them.

The Anthropic PHP SDK can run that code around every HTTP request a client sends. The feature is middleware, set through the `middleware` request option:

```php
use Anthropic\Middleware;
use Psr\Http\Message\RequestInterface;
use Psr\Http\Message\ResponseInterface;

final class TracingMiddleware implements Middleware
{
    public function handle(RequestInterface $request, \Closure $next): ResponseInterface
    {
        return $next($request->withHeader('x-trace-id', bin2hex(random_bytes(8))));
    }
}

$client = new Client(requestOptions: ['middleware' => [new TracingMiddleware()]]);
```

`$next` runs the rest of the chain and sends the request. A class is optional: the option accepts instances of `Anthropic\Middleware` and also plain callables that take the request and `$next`. With the client built in one shared file, all six jobs send the header.